An `allowedMcpServers` list in Claude Code that mixes `serverName` and `serverCommand` entries applies the name to remote MCP servers only.

```json
{
  "allowedMcpServers": [
    { "serverName": "github" },
    { "serverCommand": ["npx", "-y", "@modelcontextprotocol/server-filesystem", "."] }
  ]
}
```

An HTTP server named `github` is allowed by name, as the list has no `serverUrl` entries. A stdio server named `github` that runs `["node", "server.js"]` is blocked, because stdio servers must match a command once command entries exist.